**Q: Could someone walk me through the top of the forecast tool class in the Ruby MCP tutorial? Also, does it take a city name?**

It takes coordinates, not a city. `GetForecast` subclasses `MCP::Tool` from the Ruby SDK for the Model Context Protocol (MCP) and requires two numbers, each with a range:

```ruby
tool_name "get_forecast"
title "Get Weather Forecast"
description "Get weather forecast for a location."
annotations(**WEATHER_TOOL_ANNOTATIONS)
input_schema(
  properties: {
    latitude: { type: "number", minimum: -90, maximum: 90, description: "Latitude of the location" },
    longitude: { type: "number", minimum: -180, maximum: 180, description: "Longitude of the location" }
  },
  required: ["latitude", "longitude"]
)
```

`WEATHER_TOOL_ANNOTATIONS` is a frozen hash of `read_only_hint: true`, `destructive_hint: false`, `idempotent_hint: true` and `open_world_hint: true`. Annotations are hints, not guarantees, so a host should rely on them only for servers it trusts. The SDK rejects out-of-range coordinates before the tool's code runs.